**What's Efficient mode in Claude Enterprise?**

Efficient mode is an admin setting for Claude Enterprise that keeps the unified Claude experience on Sonnet and Haiku models. It was new with that experience, which combines chat and Claude Cowork and became generally available for Enterprise plans on October 23, 2026. The setting is one of four controls that admins have for managing usage, since agentic work can use more tokens than a quick chat depending on the task. The other three are model entitlements, spend limits, and pooled group budgets.